**Q: Running the Cookbook's LlamaIndex image notebook. Is `pip install llama-index` enough?**

No. The Claude Cookbook "Multi-modal" notebook, published March 8, 2024, installs five Python packages before it uses LlamaIndex's `AnthropicMultiModal` class for sending images to Claude. The main `llama-index` package is only the first of them:

```python
%pip install llama-index
%pip install llama-index-multi-modal-llms-anthropic
%pip install llama-index-embeddings-huggingface
%pip install llama-index-vector-stores-qdrant
%pip install matplotlib
```

The Anthropic multi-modal integration has its own install line, `llama-index-multi-modal-llms-anthropic`. The notebook also installs the Hugging Face embeddings and Qdrant vector store packages, and it uses `matplotlib` to display the sample images with `plt.imshow`. These commands use the `%pip install` form because they are run inside notebook cells.